A Google credential may or may not name a project, and that decides how much a self-hosted Claude Managed Agents server on the `vertex` provider must be told. If the credential names one, no project setting is required. If it doesn't, the Google Cloud project for the model calls has to be supplied in `inference.project_id`, whose environment variable is `CMA_INFERENCE__PROJECT_ID`. Other providers don't use that setting.